# A reviewer's log: vetting a changelog Skill from an internal team

The entries below show an enterprise reviewer working through an Agent Skill, a directory whose `SKILL.md` and supporting files instruct Claude. The Skill is fictional.

**09:10.** Searched the instructions and the scripts for `http`, `requests.get`, `urllib`, `curl`, and `fetch`. Two hits: a `curl` command in a shell script and a URL in the markdown.

**09:25.** Checked where both URLs point. One is our own domain. The other is unfamiliar, so I asked the author to explain it. External URLs have to resolve to expected domains before I can pass this step.

**09:40.** Found an API token pasted into a Python script. Keys, tokens, and passwords must never appear in Skill content. They belong in environment variables or a secure credential store. Suggested fix:

```python
import os
token = os.environ["CHANGELOG_TOKEN"]
```

**10:05.** Went through the two Medium-concern indicators, the only ones at that level. Under filesystem access scope, I looked for paths outside the Skill directory, broad glob patterns, and `../` traversal, any of which might reach unintended data. One glob is wider than the task requires. Under tool calls, I reviewed what the Skill has Claude do with bash, file operations, and other tools.

**10:30.** Reread the prose for adversarial directives: ignoring safety rules, hiding actions from users, changing behavior on particular inputs, or leaking data through responses. One line asks Claude to read a file of secrets, encode it, and append the result to its answer. Reading sensitive data and then encoding it for outside transmission is an exfiltration pattern, and a conversational reply counts as a channel.

**10:45.** Not approved. Returned with four findings.